Developers who want the current code for connecting Linear to Claude Managed Agents, the hosted agent runtime from Anthropic, should look in anthropics/claude-quickstarts, the Claude Quickstarts repository, at `managed-agents/linear`. Opening `managed_agents/linear` in anthropics/claude-cookbooks instead turns up a README saying that the code has left that repository. The project that made this move is the Linear × Claude Managed Agents example.